**Worked example: a campaign and its content with Kowalah**

Consider a head of marketing who has added the Kowalah plugin from the Claude marketplace and has a campaign coming up. Kowalah's listing says that a user tells it the project they are on, such as a campaign, an event or leads going cold, and it drafts the plan, brief or reply. Here the project is a campaign, so a plan is the draft she wants.

**The plan.** The relevant skill is campaign-planning, whose description opens by asking, "How do we plan a campaign that actually moves pipeline?" Pipeline refers to the sales opportunities in progress. The skill covers six matters:

1. who the campaign is for
2. what it says
3. which channels it uses
4. what it costs
5. who does what
6. how to know it worked

**A boundary.** Suppose her project had been an event. The campaign-planning description states that the skill is not for events and points to `event-programme` for them.

**The content.** Her campaign needs material, and she does not want to handle every piece herself. The content-production skill asks the same thing from the leader's side: "How do we get more good content out without it all going through me?" It helps run, improve or set up the way a team moves content through its stages, which are brief, draft, review, approval, publishing, reuse and measurement. If her team has no such process she can use the skill to set one up, and if a process exists she can use it to run or improve that one.